Verifying where a workspace stores Safety Cases and Transcripts takes a look at the Claude Console, because objects from test requests don't show that either arrives. With Enterprise Frontier Safeguards (EFS, beta) on Claude Models on Google Cloud (Anthropic managed), open the Workspaces page at https://platform.claude.com/settings/workspaces and select the EFS workspace. Your own bucket should appear under **Data retention**, in the entry labeled **Cases, transcripts**.